Halfway through writing a login service for Claude Desktop, Luis Ortega hit a question: what should his server say while an employee is still in the browser and has not yet approved?

In Claude Desktop's device-code bootstrap mode, his bootstrap server (the endpoint that returns per-user configuration) is also the authorization server. The app polls `token_endpoint` with `grant_type=urn:ietf:params:oauth:grant-type:device_code` and the `device_code` that the server issued. Until the user approves, Luis returns:

```json
{"error":"authorization_pending"}
```

After approval he returns the token and its lifetime:

```json
{ "access_token": "eyJhbGciOiJSUzI1NiIs...", "expires_in": 3600 }
```

One handler remains. When `GET <bootstrapUrl>` arrives with a valid bearer, the server looks up the user from the token's claims and responds with that person's configuration.